**Can a plugin entry in my Claude Code marketplace point `hooks` at a file, or list several in an array?**

Not yet. Inside a `marketplace.json` plugin entry, neither the file-path form nor the array form of `hooks` is supported. Running `claude plugin validate` on the marketplace flags `plugins[i].hooks` with this message:

```
The file-path and array forms are not yet supported in a marketplace entry
```

The level of this message isn't fixed. It is a Warning, except when the message also says the plugin won't load, and then it is an Error. Read the whole line in the validator's output to find out which of the two cases applies to your entry.